**What is the PDF.net thing I keep seeing in the Claude marketplace?**

PDF.net is a plugin listed in the Claude marketplace, under the short description "Generate and edit pdfs." Adding it connects the pdf.net service to Claude, so you can edit, generate and organize PDF files from inside a chat. Its listing describes changing text in existing PDFs, creating new documents from a prompt, merging, splitting, compressing and converting files, translating whole documents, and sorting your pdf.net library into folders. You add it with the "Add to Claude" button on its marketplace page.